**Comparing two descriptions of the Pyvar Liquidity Risk plugin**

The Claude marketplace listing for Pyvar Liquidity Risk describes the plugin's coverage twice: once in a short tagline for the plugin, and once in the description of its only skill, `pyvar-liquidity-risk`. Both give the same count of 40 functions, but they name different topics.

| Topic | Plugin tagline | Visible skill description |
|---|---|---|
| LCR (liquidity coverage ratio) | Named | Named |
| NSFR (net stable funding ratio) | Named | Named |
| HQLA (high-quality liquid assets) | HQLA | HQLA classification |
| Cash flow | cash flow | cash-flow ladders |
| Intraday | intraday | intraday liquidity |
| ILAAP (internal liquidity adequacy assessment process) | Named | Not shown |
| LiqVaR | Named | Not shown |
| Stress scenarios | Not named | Named |
| Survival horizon | Not named | Named |
| Funding concentration | Not named | Named |

Five topics appear in both places. The skill description is the more specific on three of them: it says that the HQLA work is classification, that the cash-flow work is ladders, and that intraday refers to intraday liquidity. ILAAP and LiqVaR are named only in the tagline. Stress scenarios, survival horizon and funding concentration are named only in the skill description, which is cut off after the last of these, so the visible text is incomplete.

The skill description also states something that the tagline omits, namely where the functions run. By the listing's account, the 40 functions are pyvar's, and `pyvar-liquidity-risk` runs them on the live pyvar.com API. A reader asking whether the plugin covers survival horizon or ILAAP will find both on the listing, each in a different line.